**`remoteControlAtStartup` in project and local settings**

`remoteControlAtStartup` can be switched off, but not on, from a project's Claude Code settings files. A `false` in `.claude/settings.json` or `.claude/settings.local.json` is honored even when a managed source deployed by your organization sets `true`. A `true` in either of those files is ignored. One situation is treated separately: a `true` delivered through server-managed settings falls under the guidance on enabling Remote Control for all sessions.

```json
{
  "remoteControlAtStartup": false
}
```